A team that has not linked its CRM, email, calendar or other tools can still run all the skills in a sales plugin from Anthropic. In that situation each skill is open about its limits, telling the user what it drew on and what was out of its view. This behavior is described under the heading "Works with files, better with your tools" in the README of the sales plugin in anthropics/knowledge-work-plugins.